During code review, Manoj Kowalczuk notices that a teammate's script logs each removed agent note by reading a field called `id` from the response. The response also has a second field naming the same note, and he wonders which one the team should depend on.

The script calls the Claude API's beta Delete a Memory endpoint, which returns a `BetaManagedAgentsDeletedMemory` confirmation:

```json
{
  "id": "id",
  "memory_id": "memory_id",
  "type": "memory_deleted"
}
```

Both `id` and `memory_id` carry the ID of the deleted memory, a `mem_...` value; the values above are placeholders. The difference is status: `id` is deprecated, and `memory_id` is the field to use in its place. Manoj asks for a one-word change so the log line reads `memory_id`. The logged value stays the same, and the script stops relying on a deprecated field.